**Quarterly capacity audit for MCP tunnels in Claude Enterprise: a checklist**

Several maximums for MCP tunnels in Claude Enterprise count items that are no longer useful, so an organization can drift toward a limit without adding any capacity. Run through this list for the organization and then for each tunnel.

1. **Tunnels: 10 per organization.** Count every tunnel that isn't archived, and include research preview tunnels in claude.ai. At the cap, claude.ai displays "Limit of 10 tunnels reached".
2. **Connect tokens: 20 per tunnel.** These let a tunnel client connect and receive requests. List the ones that have expired but were never revoked, because each of them still takes a slot.
3. **Setup tokens: 20 per tunnel.** These let the tunnel stack's setup component manage the tunnel's certificate authorities (CAs). The same rule applies: revocation releases the slot, and expiry doesn't.
4. **CAs: 2 per tunnel.** A CA signs the server certificate, and one created by the setup component is valid for 5 years. Count CA certificates that aren't revoked, whether or not they have expired. With both places taken, claude.ai shows "Limit of 2 certificates reached", or setup fails. Note the expiry date as well: requests fail when the CA expires, and replacing it requires a new setup token from an Owner.
5. **Routes: 100 per tunnel.** Record the current total.
6. **Tunnel clients: 4 at a time per tunnel.** Confirm that at most 3 are running.

As an example, take a tunnel with 18 expired, unrevoked setup tokens and 2 valid ones. It is at its maximum of 20 although only 2 tokens work. Revoking the 18 brings the count down to 2.